**Files API and Skills API: no beta header**

The Claude Files API and the Claude Skills API are both out of beta. Requests to them need no `anthropic-beta` header, which is the header used to opt in to beta features. This sets them apart from Claude Managed Agents endpoints, which do require one: `managed-agents-2026-04-01` for resources such as agents and sessions, or `agent-memory-2026-07-22` for memory stores.